# Code review: enabling the Compliance API on Claude Platform on AWS

The change under review is a shell script that turns on an organization's Compliance API through the Update Compliance Settings endpoint on Claude Platform on AWS.

```bash
curl https://aws-external-anthropic.$AWS_REGION.api.aws/v1/organizations/compliance_settings \
    -H 'Content-Type: application/json' \
    -H 'anthropic-version: 2026-10-21' \
    --aws-sigv4 "aws:amz:$AWS_REGION:aws-external-anthropic" \
    --user "$AWS_ACCESS_KEY_ID:$AWS_SECRET_ACCESS_KEY" \
    -H "x-amz-security-token: $AWS_SESSION_TOKEN" \
    -H "anthropic-workspace-id: $ANTHROPIC_AWS_WORKSPACE_ID" \
    -d '{
          "state": {
            "type": "enabled"
          }
        }'
```

**Signing: approved.** The call is signed with AWS SigV4 through `--aws-sigv4` and `--user`, and it sends the session token and the `anthropic-workspace-id` header.

**Request body: approved.** The author asked whether `state` must be an object. It does not have to be. The parameter takes `{"type": "enabled"}` or `{"type": "disabled"}`, and the strings `"enabled"` and `"disabled"` work in their place.

**Response check: change requested.** The author plans to confirm success by comparing the returned `state` with the string `"enabled"`. That comparison will not match, because the response always uses the canonical object form, even after a shorthand request. A successful 200 call returns an `OrganizationComplianceSettings` object such as `{"state": {"type": "enabled"}, "type": "compliance_settings"}`. Compare `state.type` instead.

**Reruns: no guard needed.** The author worried about the script running twice. Setting `state` to the value it already has succeeds and leaves the Compliance Settings unchanged, so a second run against an enabled organization does not alter anything.